**New to Claude Code here. When I open a folder that has hooks, will I be told where they come from? And how would I know if my admin's hooks didn't load?**

Claude Code 2.1.329 (November 19, 2026) added a warning for each case. The trust dialog, the prompt that asks whether you trust a folder, gained a warning that says where that folder's hooks are declared, so you have that information when you decide.

For hooks defined in managed settings, the release added a warning that appears in the conversation when those hooks fail to load. That warning was added for Claude Desktop and other non-interactive hosts.